Two runs of the same report at a concert-ticketing company disagree: Monday's lists far fewer Claude events than Tuesday's, though nothing was deleted. The developer finds the cause in one line of his paging loop, which quits whenever a response holds fewer items than he asked for.

That shortcut is unsafe with the Compliance API Activity Feed, `GET https://api.anthropic.com/v1/compliance/activities`. The `limit` parameter caps the number of activities in a response, but a page can hold fewer than `limit` entries while older ones are still waiting. The signal to stop is the response field `has_more` being `false`. While it is `true`, he passes the response's `last_id` as `after_id` and fetches again, whatever the page size was.

```text
page = GET /v1/compliance/activities?after_id={cursor}&limit=100
store(page.data)
if not page.has_more: break
```